Symmetry misled a programmer at an elevator-maintenance company. Records of Anthropic's access show both an ID and a UUID for the organization, and both for the workspace, so all four went into the hash input. Nothing matched.

Three of the four belong. On Claude Platform, the beta transparency log for Access Transparency builds each leaf (the hashed form of an event) from a fixed field set defined by the leaf version. `organization_id`, `organization_uuid` and `workspace_id` are in the set for versions `0x01` and `0x02`. `workspace_uuid` is in neither.

Whatever the Compliance API's Activity Feed serves outside the version's set is ignored during a rebuild. That includes `transparency_log_leaf_index`, the integer pointing to the event's position in the log. These two served lines leave no trace in the leaf:

```json
"workspace_uuid": "b6ce2143-1083-d4a7-247c-17530f55a076",
"transparency_log_leaf_index": 17
```

Selecting the version's fields by name handles both exclusions.